Shopping for a whole outfit at once, instead of picking out individual products, is the purpose of the AI stylist that J.Crew put on JCrew.com on November 12, 2026. The tool runs on Anthropic's Claude models and responds to shoppers with complete looks. J.Crew named it Style Advisor.